**Outline of the AI Fluency for Scientists course?**

Claude Academy's AI Fluency for Scientists (beta) is divided into six sections, in this order:

1. Lay the groundwork
2. Give AI the context and goals it needs
3. Build good habits for working with AI
4. Learn to work agentically
5. Find the edge of Claude's evolving capabilities
6. Set benchmarks for the progress that matters to you

The path starts with planning how you collaborate and what you share, moves through context and seven working habits, then reaches whole-workflow handoffs, testing how far AI can go, and measuring new models on your own tasks.